Learning which endpoints and functionality the target API offers is the first job when building an evaluation for an MCP server. That means reading the API's documentation and, where ambiguity exists, pulling further information from the web. The work should be split across parallel subagents as far as possible, each restricted to examining documentation on the file system or the web. In the evaluation guide of Anthropic's mcp-builder skill, in the anthropics/skills repository, this opening stage is called step 1, Documentation Inspection.